# Template notes: adapting a secret store block from AWS to Azure or Google Cloud

A platform team keeps one settings template for new installations of a self-hosted Claude Managed Agents server. The template was written for AWS:

```yaml
secret_store:
  type: aws_secrets_manager
  prefix: agents/
  region: us-east-1
```

The block selects the secret manager that holds vault credentials. If `secret_store.type` is absent, those credentials stay in the server's database. Once it is present, `secret_store.prefix` is required; it is the start of the name of every secret that the server creates.

An installation on Azure changes all three lines:

```yaml
secret_store:
  type: azure_key_vault
  prefix: agents-
  vault_url: https://my-vault.vault.azure.net
```

The trailing `/` had to go, because an Azure Key Vault prefix must end with `-`. The `region` line went too: `secret_store.region`, the AWS Region that holds the secrets, is for `aws_secrets_manager` only and is required there. Its place is taken by `secret_store.vault_url`, the key vault's URL, which `azure_key_vault` alone uses and requires.

An installation on Google Cloud follows the same pattern:

```yaml
secret_store:
  type: gcp_secret_manager
  prefix: agents_
  project: my-project-id
```

Here the prefix can end with either `-` or `_`. The store-specific setting is `secret_store.project`, the ID of the Google Cloud project that holds the secrets, required for `gcp_secret_manager` and limited to it.

The fourth possible type is `hashicorp_vault`. It shares the AWS rule for the prefix, so `agents/` can stay as written, but `region`, `project`, and `vault_url` do not apply to it.

The environment variable names for the two shared settings are `CMA_SECRET_STORE__TYPE` and `CMA_SECRET_STORE__PREFIX`.